Someone building a first Zoom App has several official starting points, as curated by the partner-built Zoom plugin for Claude in Anthropic's `knowledge-work-plugins` repository. A Hello World app in vanilla JavaScript is in `zoomapps-sample-js`. A getting-started workshop is in `zoomapps-workshop-sample`. Developers who want a more advanced example in React are pointed to `zoomapps-advancedsample-react`. The Zoom Apps SDK itself, as an NPM package, has its repository at github.com/zoom/appssdk, listed under the name `appssdk`.